Adding two gems is the first step for Ruby code that keeps its own Model Context Protocol (MCP) connection and calls Claude. The second gem is the official MCP one, which Anthropic's client-side helpers rely on:

```bash
bundle add anthropic mcp
```

From there, a resource headed for upload passes through `Anthropic::Mcp.resource_to_files(resource)`, while one headed into a message passes through `Anthropic::Mcp.resource_to_contents(resource)`. An MCP prompt message takes on Claude API format with `Anthropic::Mcp.message(message)`. Server tools become Claude API tools for the SDK's tool runner with `Anthropic::Mcp.tools(tools, mcp_client)`.